# `FallbackCreditToken` and request options on a resume

`FallbackCreditToken` and request options are excluded from what a resume reuses on a message thread (beta) in the Anthropic Go SDK. A resume continues a turn that stopped early and takes the stopped call's other params for that request. Since options are left out, one such as `option.WithAPIKey` has to be passed again on the call that resumes the turn.